**`reference/connector-queries.md` in tax-season-organizer**

The file `reference/connector-queries.md` belongs to the tax-season-organizer skill in Anthropic's small-business plugin. It explains how to pull data from each ledger the skill supports, namely MYOB, NetSuite, QuickBooks, Xero and Zoho Books. It also covers PayPal, Square and Stripe. The file includes the vendor-level fallback; in 1099 prep, QuickBooks may return only category-level totals with no payee breakdown, and the user then needs to export a Transaction List by Vendor.